While testing Claude Desktop on a spare laptop, Aisha, an independent penetration tester, found behavior that looked like a security flaw. She was about to post it in a public forum because she did not know who at Anthropic to tell.

Anthropic manages its security program through HackerOne, and vulnerabilities are reported through a HackerOne submission form. Aisha can file her finding at https://hackerone.com/4f1f16ba-10d3-4d09-9ecc-c721aad90f24/embedded_submissions/new. The same form serves someone who finds a problem in Claude Desktop on third-party (3P) mode, where inference runs through a provider the organization configures. To compare her finding with the intended design first, she can read the security architecture and threat-model documentation on the Anthropic Trust Center at https://trust.anthropic.com.